The help desk lead at a parks agency wants every employee to see the same support message in Claude Desktop. Emailing the wording to each organization owner has produced five slightly different versions.

A tenant administrator in Claude for Government can lock a value on the **Config** page for every organization:

1. In the web portal's tenant view, which covers all organizations, open **Config**.
2. Under **Appearance**, turn on the Claude Desktop banner and enter its text.
3. Choose **Must use this value**, then save.

In each organization's own Config, the banner now shows as locked and cannot be changed there. The lock is set at the tenant level, so an organization owner who wants it applied agency-wide needs a tenant administrator to do it.